Changing a filter or the sort order while reusing a pagination value gets a 400 error from Anthropic's beta Safety Cases API (Compliance API). A job that saves yesterday's paging position and sends it today with a newer `updated_at[gte]` runs into that refusal, because the filter now differs. The value in question is `next_page`. It's valid inside a single list result only, so discard it when the run ends.